**Front-loading everything versus fetching it later**

*For years my habit has been to put all the background an agent might need into the first prompt. A colleague says Claude's memory tool allows "just-in-time" context. What does that mean in practice?*

Just-in-time context retrieval means that information enters the context when it is needed instead of all at the start. With the Claude API memory tool, available on Claude 4 and later models, the agent writes what it learns into memory files and reads those files back on demand. The active context then stays focused on the task at hand. The benefit shows up in long-running sessions, where the accumulated material would otherwise overwhelm the context window. Storage is client-side, so your application runs the reads and writes that Claude requests.